**Will a header the conversation has never used discard cached tokens?**

None were discarded in Anthropic's October 21, 2026 test on Claude Fable 5.1, Claude Opus 5.5, Claude Sonnet 5.5, and Claude Haiku 5.5, which used one-word replies. A system message without any beta header read the previous request's cached content in full 15 times out of 15. A request introducing a beta header mid-conversation did so 54 times out of 54, which is the case that a first per-message effort change may create.